**MCP servers not working in Claude Desktop on Windows**

MCP servers in Claude Desktop on Windows can fail in two visible ways: their toggles don't respond, or the servers don't connect. Four checks apply to both. Make sure the server is properly configured in your settings. Restart the app. Open Task Manager and verify that the server's process is running. Read the server logs and look for connection errors.